To find out which calls your backend made to a Managed Agents session, look at the spans produced in your own process. Every request that your code sends through the Anthropic SDK, including an event delivered to the session, can get its own OpenTelemetry span. This client-side record comes from SDK tracing. It is available for Managed Agents on the Claude API, Claude Platform on AWS, and Claude Models on Google Cloud (Anthropic managed), with any Claude model.